**Q: I assumed the connectors that show an app inside a Claude chat were desktop-only. Can I use them on my phone, and will they all look alike?**

They aren't limited to the desktop. Interactive connectors, the connectors that display an app from a connected service inside a Claude conversation, work in claude.ai on the web, in the Claude desktop app, in Claude for iOS, and in Claude for Android.

They won't all look alike, though. Each connector's developer builds their own app, so both what appears on screen and what you can do in it differ from one connector to the next. One app might let you filter a list, another might let you check off a task, and another might let you send a message you drafted.